# Reading the status messages of a Cloud KMS key setup in Claude

Setting up a customer-managed encryption key (CMEK) from Google Cloud KMS produces a handful of on-screen messages. Each belongs to one product and one moment.

| Message | Product | When it appears | Meaning |
|---|---|---|---|
| **Connected** | Claude Platform | After **Verify** in the **Encryption keys** list | The check passed |
| **Connection failed** | Claude Platform | After **Verify** | The check did not pass |
| **Workspace settings updated.** | Claude Platform | After attaching the key to a workspace | The attachment was saved |
| **Encryption key configured.** | Claude Enterprise | After **Add** | The key protects data written from then on |
| **The encryption key couldn't be added.** | Claude Enterprise | After **Add** | Find the cause and retry |

The Claude Enterprise check may run for as long as 30 seconds before either result shows.

**Workspace settings updated.** is followed by outside evidence: once the key takes effect, Anthropic's calls to it appear in your cloud provider's audit log. In Google Cloud that depends on Cloud KMS Data Access audit logs, which are off by default.

One precondition is easy to miss on a key that predates the project. Verification fails without the label `anthropic-org-<ORGANIZATION_UUID>` set to `true`, the Anthropic organization ID being in lowercase. This command adds it and preserves labels already present:

```bash
gcloud kms keys update <your-key-name> \
  --project=<your-project-id> \
  --location=<region> \
  --keyring=<your-keyring-name> \
  --update-labels=anthropic-org-<ORGANIZATION_UUID>=true
```

Take the key name, project, location and key ring from the key's full resource name, and grant Anthropic's service account access to the key afterward.

Two of the messages mark permanent changes. After **Workspace settings updated.** or **Encryption key configured.**, the key can't be removed or replaced, and deleting it makes the protected data unrecoverable by Anthropic.